**I assumed the "Key Findings" part of a /review-contract report lists every problem in the contract and tells me what to do about each. Correct?**

No, Key Findings is a short list. The output format of the /review-contract skill, part of Anthropic's Legal Productivity Plugin, limits it to the top 3-5 issues, shown with severity flags. The detail on each major clause goes in a separate Clause-by-Clause Analysis. Guidance on what to do is split across the last two sections. Negotiation Strategy holds the recommended approach, the priorities and the concession candidates, meaning points that improve your position but can be conceded strategically. Next Steps lists the specific actions to take. The skill describes all of this as assistance with legal workflows, not legal advice.